**The shape of `updatedToolOutput` in Claude Code**

The value of `updatedToolOutput`, which a Claude Code `PostToolUse` hook returns to replace a tool's output, must match that tool's output shape. Built-in tools return structured objects, not plain strings; `Bash`, for example, returns `stdout`, `stderr`, `interrupted` and `isImage`. When the value doesn't match a built-in tool's shape, Claude can receive the tool's own result instead of the replacement. For an MCP tool, the value is a string or an array of content blocks:

```json
[{"type": "text", "text": "[redacted]"}]
```